**Structured data from many kinds of sites**

Social media, e-commerce, search engines, maps and travel sites are the five kinds of site that Apify's listing in the Claude marketplace names as places to extract structured data from. The listing then widens the claim to cover any other website. The extraction is done with the tools in Apify's marketplace for web scraping, crawling, data extraction and web automation, and Apify calls those tools Actors.